Product writers at a cosmetics brand get each plugin build the moment it is uploaded, half-tested wording rules included. The developer wants uploads to sit still until approved.

A pin does this in the Plugins API for Claude Enterprise. The developer sends the version that should be served, even if it is served already:

```
POST /v1/organizations/plugins/{plugin_id}
{"served_version_id": "<the version's ID>"}
```

This sets the pin through the API, however any earlier pin was set, and later uploads are stored without being served.

There are two cautions. Pinning is permanent, so every later build meant for members must be promoted with the same request. And the version's scan comes first: in pipeline setup, pin when `content_scan` is `null` (not scanned) or `completed` with `pass` or `warn`. Any other result has to be handled before going on.